**Q: We're standing up self-hosted Claude Managed Agents on Google Cloud. A teammate says that `inference.provider: vertex` is the whole configuration, because Google credentials cover everything else. True?**

That isn't enough. The `vertex` provider always requires `inference.region` (`CMA_INFERENCE__REGION`), which names a location in Google Cloud's Agent Platform. It has no default.

Your teammate may be right about the project, though. `inference.project_id` (`CMA_INFERENCE__PROJECT_ID`) names the Google Cloud project that the model calls are made in. It is required unless the Google credential already names a project.

```yaml
inference:
  provider: vertex
  region: "<location>"
  project_id: "<project>"
```

Check your credential. If it names a project, you can drop the last line, but the region stays either way.